**I use Claude's Gmail, Calendar, and Drive connectors heavily. Is there any throttling, and is one question always one call to Google?**

Rate limits do apply to Claude's Google Workspace connectors, and they follow Google's API quotas. One question is also not always one request. Claude works out which tools it needs for your prompt, and a complex query may require multiple API calls to answer. A request that compares an email thread with several calendar events, for example, is the kind of query that may take more than a single call.